**Q: If MCP starts copying request info into HTTP headers, will my existing network gear be able to use it, or do I need special products?**

Standard gear should be able to use it. SEP-2243, the Model Context Protocol proposal that mirrors JSON-RPC fields into HTTP headers on the Streamable HTTP transport (created 2026-02-04, status Final), cites wide support for header-based routing and processing. It covers all major load balancers, naming HAProxy, NGINX, Cloudflare, F5 and Envoy/Istio. It also counts 9 of 11 popular rate-limiting solutions, so confirm that yours is not one of the exceptions. Most observability solutions can extract data from HTTP headers too. SEP-2243 is a historical record of the accepted design, and the current MCP specification holds the authoritative requirements.